Ninety percent of his lines of code, Bradley Axen said in Anthropic's Block case study, were being written by an AI tool, a figure he admitted might sound exaggerated but insisted was true. He gave two reasons: a wish to use what he builds, and how effective the tool had become. The tool was codename goose, which Block first made as a coding assistant, a basic feedback loop meant to help Axen's team write better code, and later found useful well outside software development. Axen is Block's Principal Data and Machine Learning Engineer.